A developer adding meal descriptions to a restaurant ordering kiosk sends her first request to Claude through her company's AWS account. The response arrives with a sensible description of the soup. She then opens the Claude Console to see the call recorded and finds an empty Usage page. She starts to suspect that she is looking at the wrong organization.

On Claude Platform on AWS, usage data can need a few minutes before it shows up in the Claude Console, so a blank Usage page straight after a first API call can simply be that delay. She waits a few minutes and looks again. Meanwhile she can confirm where she is: when she signs in through the AWS Console, the **Account managed by AWS** indicator appears at the bottom-left of the Claude Console sidebar.